The quick first pass of a measured latency search runs Claude API configurations (combinations of model, effort and thinking) on part of the eval. Two of its settings are fixed beforehand under rule 4, the rule on what counts as a difference in seconds. One is the subset of tasks the pass uses. The other is the margin under the quality bar that drops a configuration, for example the quality noise plus a few points.